**Getting a 401 from the Managed Agents API. Sometimes a 403. What now?**

The troubleshooting list in the launch-your-agent Claude Code skill groups both status codes together and names three causes: the API key isn't in your `.env` file, the key has a typo, or there is a billing issue. Its fix is to correct `.env`, re-`source` it, and retry once. In the skill's setup for Claude Managed Agents, `.env` holds the `ANTHROPIC_API_KEY` value and is loaded in each terminal like this:

```bash
set -a; source .env; set +a
```

Run that line again after editing the file, then repeat the failed call a single time.